To learn the big pain points in sales, marketing, operations or support, which he said he did not know himself, DoorDash CTO Andy Fang turned to employees who were naturally gravitating to AI tools, some in their spare time. These people are asked to identify the problems and then fix them with agents, or help coworkers through a shared set of skills. In his Office Hours interview with Boris Cherny, Fang said DoorDash was calling them AI champions.